**Glossary: terms from Anthropic's Zendesk case study**

**Custom agent.** An AI agent that a Zendesk customer creates for service work specific to its business. Zendesk chose Claude Sonnet 4.6 to power these agents.

**Testing system.** The evaluation setup used across Zendesk products. It scores a model on 15 metrics, using agents like the ones customers actually write. The team of Abhinay Kathuria, Director of AI/ML at Zendesk, ran models from Anthropic and other providers through it and runs it again whenever a new model comes out.

**Cost per task.** The measure that Kathuria urges Zendesk customers to consider when judging a model. His position is that token price can't be looked at in isolation: "You have to look at the cost per task."

**Router.** A component that Zendesk was building, at the time of the case study, to send each task to the right place. Simple requests, such as working out what a customer is asking for, take a single call to Sonnet. Harder requests enter a longer process in which the agent plans its steps before it acts.

**Skill.** What a custom agent saves after a run. The agent reviews its own work and stores what it learned so that it can use it next time.

**Autonomous Service Workforce.** Zendesk's name for its long-term goal, in which AI handles 80% or more of customer and employee requests while people, helped by AI, handle the remainder. As its next step, Zendesk planned to offer more specialized agents built for specific industries and types of work.